**Log retention and log group naming in the long-horizon coding agent demo**

Seven days is the default CloudWatch log retention in the CDK stack of Anthropic's re:Invent 2025 demo, the archived riv2025-long-horizon-coding-agent-demo repository. The number comes from the `logRetentionDays` context variable, whose default value is `7` and which can be overridden with `cdk deploy -c key=value`. Naming the log group depends on a different input, one that ships with the placeholder default `YOUR_AGENT_RUNTIME_ID`. That input is the `agentRuntimeId` context variable.